**AWS services in the Claude apps gateway reference deployment**

The reference deployment of Claude apps gateway on AWS, kept in `examples/gateway/aws` of the anthropics/claude-code repository, is built from these parts: ECS on Fargate or EKS, Amazon RDS for PostgreSQL, AWS Secrets Manager, and IAM-role auth to Amazon Bedrock. Bedrock is the gateway's upstream. ECS on Fargate and EKS are alternatives to each other. The deployment is offered as a working example to adapt, and it is not a supported production deployment.